**zoom_commerce:read:admin**

`zoom_commerce:read:admin` is a Zoom classic OAuth scope described as "Zoom commerce API read access for account admin". The Zoom plugin in Anthropic's `knowledge-work-plugins` repository lists it under ZoomCommerce. Its APIs retrieve a Zoom partner's quotes, orders, deal registrations and the campaigns those can be associated with, paid and trial subscriptions, subscription changes, and associated accounts. They also return invoices and billing documents for distributors or resellers (including PDFs), files attached to a quote or deal registration, the product catalog and the downloadable pricebook.